**Two quick ones on browser approvals: what signals yes or no, and what exactly am I saying yes to?**

For Claude's browser toolset (beta, Python and TypeScript SDKs), the `confirm` callable is the function the SDK consults before running a call, and its answer is a boolean. `True` in Python or `true` in TypeScript lets the pending call go ahead. `False` or `false` refuses it.

Your yes refers to the page as the most recent state report described it, meaning the browser state last reported to the SDK. A live page keeps moving, so it can differ by the moment the call actually executes. If a reviewer approves a call while looking at one version of a page, that approval doesn't prove the page is unchanged when the action lands.